**Troubleshooting a rejected invite, role change or removal in Claude Enterprise**

When an Admin API write on members fails with status 400 in a Claude Enterprise organization that uses single sign-on, check how the identity provider is configured. A rejected member removal is expected if the provider manages membership, which is SCIM provisioning. A rejected role update is expected if the provider manages roles, through advanced SSO or advanced SCIM provisioning. A rejected invite creation is expected if the provider creates users automatically, through JIT or SCIM.